**Where do I get the key for verifying Claude Code releases, and can I do it on Windows?**

*First step of release verification, please.*

Anthropic publishes the release signing key at a fixed URL. Import it and display its fingerprint:

```bash
curl -fsSL https://downloads.claude.ai/keys/claude-code.asc | gpg --import
gpg --fingerprint security@anthropic.com
```

Confirm that the output includes this value:

```text
31DD DE24 DDFA B679 F42D  7BD2 BAA9 29FF 1A7E CACE
```

The key is used to check the signature on a release's `manifest.json`, the file of binary checksums. Importing the key, downloading the manifest, and verifying its signature all need a POSIX shell with `gpg` and `curl`. On Windows, run those steps in Git Bash or WSL.